# How to prepare sign-in and roles for self-hosted Claude Managed Agents 0.20.0

These steps are for the person who owns identity settings in a deployment moving to 0.20.0. They apply to upgrades from 0.17.0 or earlier, except step 4, which applies from 0.16.0 or earlier.

1. **Narrow `admin`.** The new release doesn't start if `default_role` or a group pattern such as `*` makes everyone `admin`. Grant it to named groups only. Callers who drop to a lower role see only what they created.
2. **Remove `http://` addresses and the sample key.** Startup also fails on an `issuer_url` or secret manager address that begins with `http://`, including variables such as `AWS_ENDPOINT_URL`. Move them to HTTPS. Replace `<pick-a-strong-server-api-key>`, the publicly known sample server API key, which blocks startup too.
3. **Restrict shared issuers.** With an issuer that other organizations also use, such as Google or GitHub Actions, limit who gets a role. Otherwise, the server might not start, or strangers might sign in. A service that verifies agent tokens needs rules for the new claims, or a deny rule on `sub` lets tokens through.
4. **Look for `@` after the host.** An `issuer_url` containing one stops startup, so get another address from the identity provider. In `ANTHROPIC_BASE_URL`, an AWS endpoint, or a credential profile's `base_url`, write `%40`.
5. **On Docker Compose, keep a dotless issuer name.** A name such as `proxy` stops resolving, but tokens and credentials depend on it when it appears in an `issuer_url`, a vault credential, or a URL that an existing session uses. Map it to its address under `extra_hosts` in `docker-compose.yml` for `cma-server` and any `cma-egress` service. Fully qualify other dotless names for outside hosts.
6. **Tell client owners about token expiry.** Event streams close 1 minute after a single sign-on token expires, with no error, while the turn continues. Clients reconnect with a fresh token and list past events.